Six developers at a travel startup want to use Claude through the company's Google Cloud project. Lucía, who runs the cloud account, finds three of them separately trying to sign the company up.

Getting the project ready for Claude Models on Google Cloud (Anthropic managed) happens once, and an admin usually does it. Lucía follows the "Set up your account" steps in the docs, which also list the permissions she needs. They take her from subscribing in Google Cloud Marketplace to copying the workspace ID, a value that starts with `wrkspc_` and that everyone calling the service needs. She passes that ID on to the developers, who then give themselves access in their own terminals.

If the company had an existing discount, Lucía would contact its Anthropic or Google Cloud account representative before starting, since discounts can't be applied to past usage.